A real estate listing writer gets a traffic spike late in the billing cycle. Its developer has drafted a script that pauses the app once the monthly allowance from his Claude Ultra plan is spent, because he fears that requests will start failing.

The script is unnecessary while his linked Claude Console organization holds purchased credits. When the API credits included with a Max, Ultra, or Team plan run out, Claude API requests continue on the purchased balance. Included credits are spent first and purchased ones second.

If auto-reload is turned on, it adds credits to the purchased balance. It looks only at that balance and reloads when it reaches his threshold, even if included credits remain. He can buy credits or enable auto-reload on the Console Billing page at `platform.claude.com/spending/billing`.